Two conditions make the Claude API's `mcp_servers` parameter the right choice: the Model Context Protocol (MCP) server is remote and reachable by URL, and tool support is all that the application needs. The parameter has Claude connect to that server directly. Other cases belong to the beta MCP helpers of the Anthropic TypeScript SDK, found in `@anthropic-ai/sdk/helpers/beta/mcp`. They fit a local server (one launched over stdio, for instance), MCP prompts, MCP resources, and applications that want more control over the MCP connection.